**Becoming host, or host again, in a Zoom Client View meeting**

Two routes to the host role exist on the `ZoomMtg` object of the Zoom Meeting SDK Web Client View. Someone holding a host key supplies it as `hostKey` to claim the role, through the method `claimHostWithHostKey`. Taking the role back needs no key in the call, only an empty options object, and that method is `reclaimHost`.

```javascript
// Claim host with host key
ZoomMtg.claimHostWithHostKey({ hostKey: '123456' });

// Reclaim host
ZoomMtg.reclaimHost({});
```